An escape-room company collects a few lines from every team that finishes a game. Its developer plans a weekend experiment that runs the same comments through several Claude Fable and Claude Mythos versions, and his spreadsheet import only works if each run yields identical JSON fields.

The fitting feature on Claude Platform is structured outputs, which make Claude's response follow a JSON schema that the request includes. For Claude Fable, support covers `claude-fable-5`, `claude-fable-5-1` and `claude-fable-5-2`. Claude Mythos has the matching three versions, `claude-mythos-5`, `claude-mythos-5-1` and `claude-mythos-5-2`, and `claude-mythos-preview` is supported as well. That gives him seven IDs to loop over. In the Python SDK he changes only the `model` value in `client.messages.parse()`, leaves one Pydantic class in `output_format`, and writes each `response.parsed_output` to the sheet.